The Zoom Users API has four read-only GET endpoints for a user's collaboration devices and meeting-related templates, according to the partner-built Zoom plugin in Anthropic's knowledge-work-plugins repository. Two concern collaboration devices, one listing them and one getting the detail of a single device. The third gets meeting summary templates, and the fourth gets the detail of one meeting template.

```
GET /users/{userId}/collaboration_devices
GET /users/{userId}/collaboration_devices/{collaborationDeviceId}
GET /users/{userId}/meeting_summary_templates
GET /users/{userId}/meeting_templates/{meetingTemplateId}
```